Imagine that an edit to a Claude-powered app moves four eval cases from fail to pass, while rerunning the untouched code also flips about four cases. The edit's effect cannot be told apart from chance. Three paths remain: accept the best variant found so far, increase the rep count so that each variant's score is measured more tightly, or aim the loop at another target. `/claude-api hillclimb` files this situation under variance and describes it as being at the noise floor on the current lever.